**Key values just came back from a customer for their EFS setup. What's the very first thing I should do with them?**

Confirm ownership. With Enterprise Frontier Safeguards (EFS) on Claude Platform, a customer can create an encryption key in their own cloud account for your company to register with Anthropic. Anthropic doesn't check who owns that key, and whoever owns it controls the encryption of that customer's data.

So before you add the key in the Claude Console or through the Admin API, look at the AWS account, Google Cloud project or Azure tenant in the values that you received, and confirm that it belongs to your customer. Check it against your own records or with a contact that you already trust.